**What newer Claude models often bring**

Newer Claude models often offer improved performance on complex topics, improved brainstorming and collaboration, better instruction following, and other improvements that a user may find valuable. Anthropic acknowledges that these gains can come with a change from what a user is used to. During a model transition, it encourages people to explore what the newer models do differently, in addition to finding ways to preserve the features and styles of past models.